The thinking-off feature of Claude Platform, set through `thinking.type` on the Messages API, makes Claude start its answer or first tool call with no reasoning first. Its data-handling status has two parts. It is eligible for zero data retention, with restrictions that apply to Covered Models, and it is eligible for HIPAA readiness. Both statuses apply to `/v1/messages` with `thinking`. Thinking titles are an exception on the HIPAA side, since they are not HIPAA eligible.